**Can Claude tell the difference between what I typed in Claude Code and what I pasted from somewhere else? I assumed it all arrives as one blob.**

Often it can. Claude Code collapses a paste of more than 800 characters or more than three lines into a placeholder of the form `[Pasted text #N]`. On submit, Claude sees the content behind each placeholder marked as text that you pasted from elsewhere, not text that you typed.

Don't count on that marking every time, though. Pastes can reach Claude unmarked in some situations, for example during your first session after installing Claude Code.